**New admin here. How do people actually get accounts in our Claude Enterprise organization?**

Getting members into the organization is called provisioning, and Claude Enterprise offers two paths. Both run through your company's identity provider.

- **Just-in-time (JIT) provisioning** creates a member the first time that person signs in.
- **Directory sync (SCIM)** pushes members, along with their group memberships, from your directory ahead of time.

The differences are timing and groups. JIT creates the member at first sign-in and, used alone, doesn't sync groups, so you create and maintain them by hand. SCIM delivers both members and group memberships in advance. Whichever you choose, the organization needs single sign-on (SSO) configured before provisioning is turned on.